When a member uploads a file to a project or a chat, the resulting Compliance API Activity Feed data omits the file's name: as of September 24, 2026, `filename` is always `null`, an empty string, or absent on file activities. The feed does show the sensitivity labels of these uploaded files. They are Microsoft Purview sensitivity labels, abbreviated as MIP labels.